The Instructions field in Claude for Excel sets preferences that apply to every conversation in Excel. It is found by opening Settings in the add-in sidebar. Instructions suit formatting conventions such as "format numbers with thousand separators" or "always bold column headers," currency or locale preferences, and recurring context about a workflow. Instructions set in Excel apply only to Excel and are separate from Instructions set in PowerPoint or Word. The add-in is available on Pro, Max, Team, and Enterprise plans.